**Agent skills combined with dynamic MCP server management**

Agent skills can be paired with dynamic server management, the Model Context Protocol (MCP) host pattern of connecting to servers on demand and not at startup. In this combination, a skill file can declare which MCP servers it needs. The host connects those declared servers only when that skill is invoked.